A colleague emails a florist's web developer a working cURL command that asks Claude for greeting-card verses. It targets the Claude API with an API key, but the shop uses Claude Models on Google Cloud (Anthropic managed), which has no API keys.

Three edits adapt the command:

1. **Address:** replace `https://api.anthropic.com` with the project-scoped base URL.
2. **Credential:** remove `x-api-key` and send a Google access token as `Authorization: Bearer`.
3. **Workspace:** remove any `anthropic-workspace-id` header, because the workspace ID now lives in the URL.

The first lines of the command become:

```bash
curl "https://claude.googleapis.com/v1/projects/my-project-id/locations/global/workspaces/wrkspc_01AbCdEf23GhIj/invoke/v1/messages" \
  -H "Authorization: Bearer $(gcloud auth application-default print-access-token)" \
```

The remaining lines, including the `anthropic-version` header and the request body, stay as the colleague wrote them.